**Members can get a plugin without repository permissions**

People in claude.ai chat and Cowork can receive their organization's plugin even if they have no permission on the repository where it lives. This holds when a Team or Enterprise organization distributes the plugin through organization settings on claude.ai. The repository is read on the organization's behalf, using its GitHub or GitLab connection, by the mechanism named organization sync.